**If a Claude Code release channel gets rolled back, my native install follows it to the older version, doesn't it?**

Not always, from January 6, 2027. Claude Code 2.1.353 changed native installs so that, starting on that date, they stay on their current version when a release channel moves back to a release before 2.1.353.

Those older releases aren't locked out. You can still install one by naming it explicitly:

```bash
claude install <version>
```

The rule has three conditions: it covers native installs, it begins on January 6, 2027, and it concerns channels that move back to a release earlier than 2.1.353.